The Get Connector Usage endpoint of the Claude Enterprise Analytics API received a fix for `individual_auth_distinct_user_count` and `managed_auth_distinct_user_count`. Both fields had left out users who used a connector in chats reached by the session counting change, the new rule for when a Chat and Cowork unified chat counts as a session. For most organizations, most of those users are now included. Values can be higher, or can be a number where `null` appeared before. The fix covers November 19, 2026 (UTC) and later, with no recount of earlier days.